# Four kinds of movement and the traces they leave in spend reports

Chats, tag values, projects, and recorded usage can all change place or identity. Each change leaves a distinct trace in the Usage and Cost Analytics API's reports by project and project tag, a beta feature (header `analytics-usage-cost-2026-08-24`).

A chat or session can move into a project. Suppose it carried a value for a tag, and the destination project has no value for that tag. In a report grouped by `tags.claude_apps[<key>]`, the grouping for chat and session tags, the usage in that project appears under `null`. The earlier value doesn't carry over.

A project's tag value can be set, changed, or removed partway through the range. The project then occupies several rows with a single ID, one for each value that has usage or cost.

A project can be upgraded. Reports may afterward list it under two IDs, one with the prefix `claude_proj_` and one with the prefix `chan_`. The name of the `chan_` ID comes from Get Project Usage, and Get Chat Project Usage is the wrong place to look for it.

Recorded usage can move between projects. This affects some usage from before December 15, 2026 (UTC), and it alters the rows of a month that has already ended. It is one of two main reasons that a past month changes. The other is that usage and cost were revised later under the API's data freshness rules. The organization's total helps tell them apart: a move between projects doesn't alter it, so a changed total means that usage and cost themselves changed.